**To stop Claude from navigating, do I have to delete the `navigate` method from my driver class?**

Leave the class alone and pass `configs` when you construct it. For the browser toolset in Anthropic's Python and TypeScript SDKs (beta), `configs` is keyed by member name, a member being one browser action, and each entry carries an `enabled` boolean. Include only the members whose setting you're changing. With `MyBrowser` as your driver class:

```python
browser = MyBrowser(backend, configs={"navigate": {"enabled": False}})
```

TypeScript takes it inside the options object:

```typescript
const browser = new MyBrowser(backend, { configs: { navigate: { enabled: false } } });
```

Setting `enabled` to true turns a member on, but doing so for a member your class doesn't implement is a configuration error unless the class overrides `execute`.